**The option that the editor says doesn't exist**

Reopening a side project after some months, Dario wants his TypeScript coding agent to be able to take back its edits. He adds `enableFileCheckpointing: true` to the options and calls `rewindFiles()`, but neither name is recognized.

Both belong to file checkpointing in the Claude Agent SDK, which backs up files before the Write, Edit, or NotebookEdit tools modify them and restores them on request. When `enableFileCheckpointing` or `rewindFiles()` isn't available, the installed SDK may be an older version. Updating to the latest release is the fix. For Dario's TypeScript project:

```bash
npm install @anthropic-ai/claude-agent-sdk@latest
```

A Python project with the same trouble updates like this:

```bash
pip install --upgrade claude-agent-sdk
```

In Python the matching names are `enable_file_checkpointing` and `rewind_files()`.